# Message Batches API availability

The Message Batches API, which runs Claude Messages requests asynchronously, is supported by all active Claude models. Examples of supported model IDs are `claude-fable-5-2`, `claude-opus-5-6`, `claude-sonnet-5-6`, and `claude-haiku-5-5`. Its status is stable on three platforms: the Claude API, Claude Platform on AWS, and Claude Models on Google Cloud (Anthropic managed).